Promoting someone to owner, or removing an existing owner, cannot be scripted with the Admin API for Claude Enterprise. People with `owner`, `membership_admin` or `primary_owner` are closed to API edits and API removal, and those administrative roles are handed out in claude.ai organization settings. What a script can do is narrower: when it invites a person or changes a non-administrative member's role, it may choose `user` or `managed`.